**What decides between beta and non-beta Files and Skills shapes**

The headers on the request determine which response shape comes back for Files and Skills calls. Requests that carry the beta headers continue to get beta shapes. On August 27, 2026, six SDK versions quit adding them: C# 12.44.0, Ruby 1.67.0, Java 2.59.0, Go 1.68.0, TypeScript 0.122.0, and Python 1.2.0. In those releases, `client.beta.skills` matches `client.skills` and `client.beta.files` matches `client.files`. The headers in question are `skills-2025-10-02` and `files-api-2025-04-14`.